Storing agents, sessions, and session history on your own infrastructure takes more than a self-hosted sandbox, which covers only where tools and code execute. It requires operating the entire Managed Agents (beta) service, an option you request through your Anthropic account team. Even then, the default is that conversation history and tool results go to Anthropic with every model request. This option is called self-hosted Claude Managed Agents.